Adding a follow-up segment to a finished QuickDesign clip leaves three choices if the clip came from Sora 2 Image-to-Video (`sora2-i2v`). The new segment can stand alone with no expectation that the voice matches, the material can be generated as one longer Sora call, or the work can move to Seedance R2V (reference-to-video). The QuickDesign skill, part of the anthropics/claude-plugins-community repository, explains the limit: each Sora 2 call produces a new voice, which cannot be locked.